**Model-invoked and user-invoked skills compared**

The README of example-plugin, in Anthropic's claude-plugins-official repository, names skills as the preferred format for two kinds of Claude Code extension: capabilities that the model invokes and slash commands that the user invokes. Both kinds are written as a `SKILL.md` file inside a subdirectory of the plugin's `skills/` directory. They differ in what sets them off and in their frontmatter, the YAML block at the top of the file.

A model-invoked skill is activated by task context. Its template looks like this:

```yaml
---
name: skill-name
description: Trigger conditions for this skill
version: 1.0.0
---
```

A user-invoked skill runs as the slash command `/skill-name`. Its template is:

```yaml
---
name: skill-name
description: Short description for /help
argument-hint: <arg1> [optional-arg]
allowed-tools: [Read, Glob, Grep]
---
```

| | Model-invoked | User-invoked |
|---|---|---|
| Started by | Task context | The slash command `/skill-name` |
| `description` holds | The trigger conditions | Short text for `/help` |
| Other fields besides `name` | `version` | `argument-hint`, `allowed-tools` |
| File in example-plugin | `skills/example-skill/SKILL.md` | `skills/example-command/SKILL.md` |

The two templates share `name` and `description`, but the description does different work in each. In the first it states when the skill applies, and in the second it is a brief summary for the help listing. Only the model-invoked template shows `version`, and only the user-invoked template shows an argument hint and a list of allowed tools.